**Retrying into a rate limit**

Resending a request whenever a stream throws would treat a rate-limited call as though Claude had produced broken tool arguments, and would do so indefinitely if attempts are not counted. Clients that enable `eager_input_streaming` on Claude API tools do need a retry path for JSON that the SDK cannot parse, but it has two boundaries. Retries are capped, and only the parse error triggers them. The SDK's typed API errors, `RateLimitError` and `AuthenticationError` among them, are rethrown to the caller.